**Continuing a response while `resumption` is enabled**

With `resumption` enabled on a request to the beta Claude Messages API, a token may be the only way to continue a response. In that case the API returns HTTP status 400, and the client should supply the token that the paused response provided. Should the paused response carry none, the client can begin a new turn or turn `resumption` off. The code for this situation is `resumption_token_required`.